Finding a course, a short video, a hands-on project, a learning path or a certificate can be done in the middle of a chat with Claude, drawing on an organization's Coursera catalog. What makes these five types of learning content discoverable within the conversation is the Coursera connector, an integration offered through the Claude marketplace on claude.com.